Application-level logging is the way to track usage of Agent Skills on the Claude API, because usage analytics are not currently available through the Skills API. The application records which Skills are included in its requests. Monitoring also involves collecting feedback from users and rerunning evaluations periodically, which detects drift or regressions as workflows and models evolve.